To stop users of Claude Desktop on 3P from creating a project without labeling it for cost tracking, an administrator marks the usage tag (beta, version 18.57950.1 or later) as mandatory. The tag also needs an identifier of at most 64 characters, drawn from letters, digits, dots, hyphens, and underscores. In a `usageTags` entry, that identifier goes in `name`, and the optional field that enforces the project requirement is `required`, set to `true`:

```json
{"name": "client", "required": true}
```